A designer who codes is sketching a participant sidebar for a webinar-style town hall. She wants to show names, who has a camera on, who is muted, and who is connected by phone, and she wonders what data is available for each person.

In the Zoom Video SDK for Web, `client.getAllUser()` returns participant objects. The Video SDK Web reference in the partner-built Zoom plugin (anthropics/knowledge-work-plugins) lists five properties on each:

```javascript
const users = client.getAllUser();

users.forEach(user => {
  user.userId      // Unique user ID
  user.displayName // User's display name
  user.bVideoOn    // Boolean - is video enabled?
  user.muted       // Boolean - is audio muted?
  user.audio       // '' | 'computer' | 'phone'
});
```

Her sidebar can label rows with `displayName`, read the camera state from `bVideoOn` and the mute state from `muted`. The `audio` property takes one of three values: an empty string, `'computer'` or `'phone'`.